**Worked example: a refactor onto a new library in Claude Code**

This hypothetical session applies the explanations in Lydia Hallie's claude.com article of July 7, 2026 on Claude Code's model setting and effort level (the setting for how much work Claude does on a request).

A developer asks Claude Code to move a project onto a library that did not exist when the model was trained.

**First attempt.** Claude confidently calls an API that doesn't exist. This is a hallucination. Hallie's explanation is that the model's weights, the numbers set during training, generated a token sequence that looks plausible from training patterns. It is not a failed lookup, and the new library isn't in the weights.

**Second attempt.** The developer puts the library's docs in context. On enter, Claude Code packs the message, system prompt, tool definitions, CLAUDE.md, conversation history and files in context into a single API request. Claude now uses the docs, but this is "steering, not teaching." Only that request is influenced, and the underlying model has not retained the information. Suppose Claude then skips a file, doesn't run the tests and bails on the refactor partway through. Failures of that kind call for a higher effort level.

**Third attempt.** At higher effort levels Claude often begins by creating a plan, with effort influencing how deep and broad it is. The plan can change: as results come back from its actions, Claude updates its progress and its certainty about the accumulated result.

**If it still fails.** Should Claude have all the pertinent context, clearly try, and nonetheless get the refactor wrong, the signal points to a more capable model instead.